Dimensions are the fields that describe what a Claude Code Analytics API record covers. There are seven: `date`, an RFC 3339 UTC timestamp; `actor`, the user or API key; `organization_id`, the organization's UUID; and `customer_type`, `terminal_type`, `subscription_type` and `is_remote`. This excerpt from a record shows all of them:

```json
{
  "date": "2025-09-08T00:00:00Z",
  "actor": {
    "type": "user_actor",
    "email_address": "developer@example.com"
  },
  "organization_id": "dc9f6c26-b22c-4831-8d01-0446bada88f1",
  "customer_type": "api",
  "terminal_type": "vscode",
  "subscription_type": null,
  "is_remote": false
}
```